`redacted_thinking` blocks are easy to lose in code written with only the `thinking` type in mind. The Claude API can return one when it redacts part of Claude's reasoning for safety; the block has encrypted data and no text. This Python filter over a response's blocks removes it:

```python
kept = [block for block in content if block["type"] == "thinking"]
```

No warning appears, and the turn breaks. A redacted block has to go back to the API like any other thinking block.